**When the Azure admin consent step can be skipped**

An admin setting up the Claude Office add-in can pass over Azure admin consent if authentication rests on a token and not on Entra. One choice brings the step back: opting into per-user config, after which the claude-for-msft-365-install setup wizard returns to its consent step. The route with this token-based authentication is the gateway path, where the add-in talks to the organization's own LLM gateway.